# "Is anyone still using this project?" Finding out in Claude Enterprise

Before archiving a team's work, an administrator may want evidence of recent use. The route depends on which kind of project it is.

**1. Identify the kind.** Look the project up through the Compliance API's project endpoints. Since November 30, 2026, they have covered the new projects experience, which was in beta for Claude Enterprise organizations. Such a project came back with `is_coordinated` set to `true`, and its ID began with `chan_`.

**2. Get daily usage from the matching endpoint.** The Claude Enterprise Analytics API divided the job on the same date. For the new projects experience, call:

```
GET /v1/organizations/analytics/projects
```

The classic project usage endpoint reported classic projects only. A `chan_` project's absence from its results therefore says nothing about whether people use the project.

**3. List the project's sessions.** Sessions of new-experience projects come from the Compliance API's remote session endpoints. The remote session list gained a `project_ids[]` filter that returns the sessions of the projects you name:

```
project_ids[]=chan_<rest of ID>
```

It takes only IDs from the new projects experience, so this step doesn't apply to a classic project.

**4. Watch for fresh activity.** To avoid rereading every session on each check, use the option added on December 3, 2026: request the remote session list with `order_by=updated_at` and a starting time in `updated_at.gte` or `updated_at.gt`. The response holds only sessions with activity since then. Any session of the project that turns up there is evidence of continued use.